**I assumed Claude can't look at real papers, so I've never used it for literature review on my genomics projects. Am I wrong?**

That assumption doesn't hold once Claude is connected to PubMed. With the connection in place, Claude can access actual papers, pull out specific experimental details, and find citations you might miss. It provides reference links to all the articles it mentions and identifies specific sections that you can read in depth yourself. A literature review that would be a multi-day task becomes a conversation. Access to research databases is set up through connectors, and some connectors are only available using Claude for Desktop.